The digest skill in Anthropic's Enterprise Search plugin has Claude close every digest with a short block of summary stats. The block counts action items, decisions, mentions and doc updates, and then gives the number of sources and the time range covered. The template is:

```
---
[X] action items · [Y] decisions · [Z] mentions · [W] doc updates
Across [N] sources · Covering [time range]
```